Version 2.4.12 of the Zoom Video SDK supplies the signature examples in the video-sdk/linux skill of the Zoom plugin, with the caveat that current SDK headers are always to be checked. The share status callback in that version receives an `IZoomVideoSDKShareAction*` in place of `ZoomVideoSDKShareStatus, ZoomVideoSDKShareType`; its name is `onUserShareStatusChanged`. Leaving a session has two delegate forms in 2.4.12, one without arguments and one with a reason: `onSessionLeave()` and `onSessionLeave(ZoomVideoSDKSessionLeaveReason reason)`.

```cpp
virtual void onUserShareStatusChanged(IZoomVideoSDKShareHelper*, IZoomVideoSDKUser*, IZoomVideoSDKShareAction*) override {}
```